# Sorting exercise: which category, and whose storage?

Four items produced by a workspace with Enterprise Frontier Safeguards (EFS, in beta) are listed below. For each, identify its data category and whether customer-owned storage, a bucket in your own cloud account, is required.

**Item A: the model's reasoning behind an answer.** This belongs to Sealed Safety Data, which also contains prompts and responses and is encrypted in Anthropic's format. Both Claude Platform and Claude Models on Google Cloud (Anthropic managed) require your bucket for it.

**Item B: a prompt and response that a teammate opens and reads.** That is a Transcript, the readable copy made for your team. Your bucket is optional for Transcripts on Claude Platform and mandatory on Claude Models on Google Cloud (Anthropic managed).

**Item C: a Safety Case awaiting your team's review.** It falls under Safety Correspondence. The storage rule matches the one for Transcripts: you may choose on Claude Platform, and you must use your bucket on Claude Models on Google Cloud (Anthropic managed).

**Item D: the Safety Case Response your team wrote.** This is Safety Correspondence too, alongside Safety Cases and Safety Notices.

**Follow-up.** Which items carry prompt or response text? Only the categories behind A and B do. Safety Correspondence never includes prompts or responses.

The answers to B and C changed with the platform, so always state the platform before the rule. Customer-owned storage covers three of them: Claude Platform, Claude Models on Google Cloud (Anthropic managed), and Claude Platform on AWS. On Claude Platform on AWS, you provide the storage for all three categories.